A help desk lead at a hospitality group gets a ticket: a manager says his Zoom account behaved strangely yesterday. To piece the day together, she wants records of sign-ins, operations, meeting activity and any remote help sessions.

The Meetings reference in the Zoom plugin for Claude lists four activity and log reports in the Zoom Meetings API. `GET /report/activities` gets the sign in / sign out activity report (operation ID `reportSignInSignOutActivities`). `GET /report/operationlogs` gets the operation logs report (`reportOperationLogs`). `GET /report/meeting_activities` gets a meeting activities report (`reportMeetingactivitylogs`), and `GET /report/remote_support` gets the remote support report (`Getremotesupportreport`).

Two of these paths look alike, so she takes care: `/report/activities` concerns sign-ins and sign-outs, while `/report/meeting_activities` concerns meetings. All four sit under the base URL `https://api.zoom.us/v2`.